**Worked example: repairing a pinpoint cite under the brief-section-drafter skill**

A pinpoint cite points to the specific page of a source that supports a statement. The brief-section-drafter skill in Anthropic's claude-for-legal repository (litigation-legal plugin) requires a pinpoint to support the whole proposition it is attached to.

**The problem.** A draft argues that "opposing counsel said X, Y, and Z" and gives a single transcript page. The skill has Claude verify that the page supports X and Y and Z. Suppose it supports only Z. The cite is real and the passage is real, yet the passage doesn't support the proposition as stated. The skill names this the "misgrounded citation" failure mode. It says that partial support is how a tribunal catches a lawyer stretching, and calls it the single most common way a lawyer's credibility erodes in front of a court.

**Repair (a): split the cite.** Each element gets its own page:

```
said X (Tr. p. 10), Y (Tr. p. 12), and Z (Tr. p. 15)
```

**Repair (b): narrow the proposition.** The sentence is cut back to what the pinpoint actually supports, which here is Z.

**A complication.** Suppose the drafter also wants to characterize what counsel said about X but cannot find the exact words. The skill's instruction is to paraphrase without quotation marks, with clear attribution and a tag:

```
Opposing counsel argued that X [verify against record — Tr. p. __].
```

The drafter can also mark a placeholder:

```
[verify exact quote — record cite pending]
```

Filling the gap is ruled out, because the skill treats an invented quote, even one word, as a fabrication. Every `[verify exact quote]` in the output must be flagged in the reviewer note.